Mei's runner image stopped building after she dropped in a chain file holding three certificates.

That failure is intended. The standard Dockerfile lines that add the certificate authorities (CAs) of Claude Code's self-hosted Agent Proxy (public beta) to a runner image include two checks in their `RUN` step:

```dockerfile
 && ! grep -q 'PRIVATE KEY' ./*.crt \
 && (for f in ./*.crt; do [ "$(grep -o -- '---BEGIN' "$f" | wc -l)" = 1 ] || exit 1; done) \
```

The build fails when a `.crt` file holds a private key or more than one certificate. Mei splits the chain into one `.crt` file per certificate and lists each on the `COPY` line.

To trust a new CA beside the old one, she adds it under another name:

```dockerfile
COPY interception-ca.crt serving-ca.crt serving-ca-new.crt /usr/local/share/ca-certificates/agent-proxy/
```

After any CA change, she replaces the runners that are already running.